**I've used Terraform for years but the Anthropic provider is new to me. If a workspace limit's `source` is `organization`, I'd expect `value` and `org_limit` to be the same number. Correct?**

Correct. In `items.limits` of the `anthropic_workspace_rate_limits` data source, `source` shows where `value` (the workspace's number for a limiter type) comes from, and there are two cases. `workspace` means that a workspace-level override is stored. `organization` means that no override is stored, so the organization's value applies, and `value` then equals `org_limit`, the organization-level value for the same limiter type.

One condition matters: `organization` values are listed only when the data source's optional Boolean argument `include_inherited` is `true`.